**My understanding is that the Refresh button on a linked cloud account always attaches the Claude Platform organization. Mine didn't, so is something broken on my end?**

That understanding is too strong. In Anthropic's Verification Portal, clicking **Refresh** on a linked cloud account can finish without linking a Claude Platform organization. Your next step depends on which message appears:

- “No Claude Platform organization was found for this account”: if the organization was created recently, give it a few minutes and click **Refresh** once more.
- “The Claude Platform organization on this account is already managed under another Verification Portal profile”: sign in as an admin of that organization, or get in touch with Anthropic support.

Read the text that **Refresh** returned before trying anything else, since the two cases call for different actions.